**Pull request description: add live output and a JSON retry to the agent's stream step**

*Context.* This service talks to the Claude API in Python without the SDK's tool runner, and users want per-token output during tool calls. That is the case the manual `while True:` loop exists for. All of our user-defined tools now set `"eager_input_streaming": True`. Input validation, stop-reason handling and history updates remain our code's responsibility and follow this block.

```python
json_retries = 0
while True:
    try:
        with client.messages.stream(
            model="claude-opus-5-6",
            max_tokens=64000,
            tools=tools,
            messages=messages,
        ) as stream:
            for event in stream:
                if event.type == "text":
                    print(event.text, end="", flush=True)
                elif event.type == "input_json":
                    print(event.partial_json, end="", flush=True)
            response = stream.get_final_message()
        json_retries = 0
    except ValueError:
        json_retries += 1
        if json_retries > 2:
            raise
        continue
    ...
```

*Display.* One event loop prints prose from `text` events and tool input from `input_json` events. Nothing is executed from those fragments. Later code reads `block.input` from `response`.

*Why the `try` surrounds the stream.* Tool JSON that cannot be parsed at all makes the SDK raise `ValueError` during iteration, so a guard around the final-message read alone would miss it.

*Why we send no error result.* The exception comes before the `tool_use` block completes, and without a `tool_use_id` there is nothing to reply to. The handler leaves `messages` alone and issues the same request again.

*Limits.* The third failure in a row re-raises. Each successful turn zeroes the counter, so scattered failures across a long session do not add up.

*Out of scope.* API errors are a different exception type from `ValueError`. This handler lets them propagate.